The placeholder for an environment variable vault credential may show up in a request's body or in the value of one of its headers, and the Claude API has a separate switch for each place. Substitution inside the request body is governed by the boolean `body`, while substitution inside a header value is governed by the boolean `header`. Neither is required in an update. This request body enables both:

```json
{"auth": {"type": "environment_variable", "injection_location": {"body": true, "header": true}}}
```

The two switches make up `injection_location` in the beta Update a Credential endpoint.